When a Zoom Team Chat integration runs correctly on a developer's machine and then breaks in production, there are four things to suspect. DNS or HTTPS may be misconfigured. The environment may be blocking outbound calls. Environment variables or secrets may be missing. The process may also have loaded the wrong env file at runtime. This list of causes comes from the deployment troubleshooting guide of the team-chat skill in the partner-built Zoom plugin, which is kept in Anthropic's knowledge-work-plugins repository.